**The launch check in Claude Desktop**

Claude Desktop's launch check happens every time the app starts on a device connected to Claude for Government: the app asks the service whether the configuration set in the portal has changed. It works alongside the periodic check that runs while the app is open, which comes about every 10 minutes, or about every 30 minutes on versions earlier than 1.46388.1.